**Get Skill Version (Claude API, beta Skills API)**

Get Skill Version is an endpoint in the beta Skills API of the Claude API. It retrieves one specific version of a skill. The method is GET, and the path carries two parameters, the skill's identifier and the version to fetch:

```
GET /v1/skills/{skill_id}/versions/{version}
```

A successful call returns a `BetaSkillVersion` object that describes that single version.